**Saving the validated object, not an early attempt**

Ben's TypeScript service stores contact records extracted by an agent. To get them sooner, he grabs the first record-shaped object that appears in the stream, and now and then a row lacks a required field.

With structured outputs in the Claude Agent SDK, the object Ben grabs is the input of a `StructuredOutput` `tool_use` block. `StructuredOutput` is the tool Claude Code adds when `outputFormat` (`output_format` in Python) is set. That block may hold an attempt that didn't match the schema, after which the agent calls the tool again. The validated data is in `structured_output` on the result message, so Ben reads it there. Inside his loop over `query()`, where `message` is each streamed message:

```typescript
if (message.type === "result" && message.subtype === "success" && !message.is_error && message.structured_output) {
  console.log(message.structured_output);
}
```

He doesn't use a `structured_output` value from a result whose `is_error` is `true`.